An occupational therapist doubts that apps made without coding can be more than toys. Before spending an evening on her own idea, she wants examples of what ordinary users have really made.

Anthropic's case study on Vibecode, a platform for building apps from a phone by talking with Claude, describes two in detail. One user created a virtual sensory board designed for children with autism or sensory processing needs, turning their phone into an accessible therapeutic tool. Another built a marketplace app for land sales in Australia, with property listings and full transaction capabilities.

The case study also lists broader categories that Vibecode users have built: wellness apps, internal business tools, AI-powered applications, health and fitness trackers, and retail platforms. It says that each of these categories previously required professional development teams.